Three short messages will save the developer at a music-lesson platform a week of guessing. He is applying to an Anthropic program and must describe everywhere the company uses Claude, including a practice-tips feature that students see.

The form is the Enterprise Frontier Safeguards (EFS, in beta) application in Anthropic's Verification Portal. His messages go to these teams:

- **Cloud admins:** IDs of the other Claude organizations, AWS accounts, Google Cloud projects and Azure subscriptions that use Claude. For Google Cloud, he needs project numbers.
- **Product:** whether people outside the company use a product built on Claude, whether they can prompt the model, and a link to the product with a short description.
- **Security:** a security contact who is reachable 24/7. On Claude Platform, that contact has to be on the company's email domain.